**Our Inference hooks server only scans files, so I was going to reject prompt requests outright. Would that matter if the circuit breaker ever trips? How does it reset?**

It would matter. The breaker halts enforcement in Claude Enterprise Inference hooks after sustained failures from your AI security server, and automatic recovery depends on a prompt.

Beginning 3 minutes after the trip, Anthropic probes your server, at most roughly once a minute. The probe is the synthetic test prompt that **Test connection** uses: `source.application` is `config-test`, it's signed like every other request, and it holds no user content.

Any valid verdict, whether allow or deny, resets the breaker and enforcement resumes. A webhook failure, such as a timeout or error status, keeps it tripped while the probes continue. Even a file-only server has to answer this prompt normally.